**I'm new on our security team, and nobody can tell me which AI agents are running in our Claude Enterprise setup or what they're allowed to touch. Is there something that finds this out?**

WithWings is built for that job. It uses the Claude Compliance API, which lets security platforms monitor Claude activity, to discover the AI agents and sessions across a Claude Enterprise environment. It then maps their identities, permissions, and integrations.

To connect it, ask your organization's Primary Owner to enable the Compliance API, since no other role can do so. An access key comes next: the Primary Owner can create one covering every linked organization, while Owners can create keys limited to their own organization. The WithWings setup guide covers the connection.